**Four questions newcomers ask about the Managed Agents beta**

*What is in beta, exactly?*

Agent configurations in Claude Managed Agents. An agent configuration, or agent, is a reusable, versioned bundle of model, system prompt, tools, MCP servers and skills that determines how Claude behaves during a session. The feature is in beta on every model, so an agent built on `claude-opus-5-6` and one built on `claude-haiku-5-5` have the same status.

*What is a beta header for?*

Claude Platform uses beta headers to open up experimental features and new model capabilities ahead of their arrival in the standard API. For agent configurations the header is required, and its value is `managed-agents-2026-04-01`.

*Is one platform further along than the others?*

No. Four platforms offer the Managed Agents API: the Claude API, Amazon Bedrock, Claude Platform on AWS, and Claude Models on Google Cloud (Anthropic managed). All four carry it as Beta, and all four cover all models. Switching platforms therefore changes neither the status nor the model coverage. Matching status does not mean matching behavior everywhere, though: on Amazon Bedrock, some aspects of defining an agent work differently.

*An agent is only configuration. Does it have its own HIPAA status, separate from sessions?*

It does not. Claude Managed Agents is not eligible for HIPAA, and that ineligibility extends to every Managed Agents sub-feature. Agent configurations are one of those sub-features, so they are not eligible either.